When a Slack message, bot post, wake-up or subscribed-source event reaches a remote session, with or without a Poll tool call, the server classes how the session treats it. Something observed rather than sent is `world_event`, which includes a Claude session's Slack post, so the class does not identify the sender. Another agent is `peer_agent`. A person trusted to direct the session on its user's behalf is `human_principal`, and one not so treated for this event is `human_other`. Anthropic's Compliance API returns this as `authority` on a `poll_event` `delivery`, null if unrecorded or of an unlisted class.